A head of people at a retail chain is drafting a list of approved tasks for staff to try with a new AI tool, and she is unsure whom to put in charge. For Month 1 of a Claude Cowork rollout, Anthropic's guide "Deploying Claude across your organization" suggests setting the list aside. It recommends finding the power users, meaning the early adopters already experimenting with Claude Cowork in their day-to-day work, most of whom use AI for chat. These people, whom the guide calls champions, become the first pilot leads. The guide advises letting them surface the use cases that matter to their own function rather than prescribing from above, so a merchandiser or a store planner would bring back examples from their own work.